**Failure map: what stops a request, what the session absorbs, and what you must plan for**

Failures in a multiagent setup on Claude Managed Agents (beta, header `managed-agents-2026-04-01`) fall into three groups. The advisor mentioned here is a model that the session's primary thread consults mid-turn. Amazon Bedrock offers neither advisor models nor the `multiagent_20261001` type.

**Rejected outright with a 400 validation error**

| Cause | When |
| --- | --- |
| Invalid agent and advisor model pairing | Saving the agent, and again creating a session |
| An agent literally named `anthropic.advisor` in the `predefined_agents` list of `subagents` or `workflows` | While `advisor` is enabled |

A pairing is valid when the advisor meets a minimum capability level and the agent's model is not more capable than it. Equal capability is allowed, and the advisor tool's model compatibility table lists valid pairs. The advisor itself has no place in either `predefined_agents` list.

**Absorbed by the session**

The pairing is checked a third time as each consultation starts. If it has become invalid, that consultation fails and the session carries on. Interrupts are contained too. A `user.interrupt` that names the advisor thread's `session_thread_id` (`sessionThreadId` in Java, `sessionThreadID` in PHP, `SessionThreadID` in C# and Go) abandons only that consultation, and a session-level one terminates the advisor thread with no advice delivered. A failed or interrupted consultation never fails the agent's turn. The agent receives a generic notice of the failure and continues.

**Guided by your instructions**

A workflow run is a background program, written by the agent, that runs many agents. You can tell the agent in its system prompt how a run should treat one of them failing:

```text
One agent failing must not fail the run. If an agent fails to read a contract,
list that contract as not covered. When the run ends, tell me which contracts
weren't covered.
```